**Q: How do I tell from the status whether an error in a Managed Agents session is temporary or fatal? Do I need my own retry trigger?**

Claude Managed Agents (beta) separates the two cases by status. After a transient error the session moves to `rescheduling`, where it retries automatically, so the retry doesn't depend on your code. After an unrecoverable error the session ends and its status becomes `terminated`.

One caution when reading `terminated`: archiving a session produces the same status, so it doesn't always point to a failure. It never marks ordinary success, because a session that completes its work goes `idle`.